A client that gets a summary back on a Claude message thread and then tries to continue from that response's `id` receives a 404 error. Two properties explain it: earlier turns of a thread cannot be replaced, since threads are append-only, and the API discards both the summarizing response and the messages sent with the request. The fix is to send a create request that opens a fresh thread from the `compaction` block. This is the standard path for threshold compaction (beta header `compact-2026-01-12`) on threads in the Messages API.